**Q: Planning a handoff where Claude Mythos 5.2 does the heavy analysis and another model finishes the conversation. Is any Claude Opus model fine if I want the reasoning preserved?**

A: No, it has to be Claude Opus 5.6. Thinking blocks are the parts of a response that carry the model's reasoning, and most models can't read the ones that Claude Mythos 5.2 or Claude Fable 5.2 produce. Apart from those two models, which keep each other's reasoning, Claude Opus 5.6 is the single model that retains it after the switch. Send the turn to anything else, Claude Fable 5.1 included, and the Claude API drops those thinking blocks for that turn. The rule is directional: a switch from Claude Opus 5.6 into Claude Fable 5.2 or Claude Mythos 5.2 drops the earlier reasoning.